# Worked Example: A Hardened Docker Container for a Claude Agent

An Agent SDK application or Claude Code session that analyzes a codebase can run in a security-hardened container like this one:

```bash
docker run \
  --cap-drop ALL \
  --security-opt no-new-privileges \
  --security-opt seccomp=/path/to/seccomp-profile.json \
  --read-only \
  --tmpfs /tmp:rw,noexec,nosuid,size=100m \
  --tmpfs /home/agent:rw,noexec,nosuid,size=500m \
  --network none \
  --memory 2g \
  --cpus 2 \
  --pids-limit 600 \
  --init \
  --user 1000:1000 \
  -v /path/to/code:/workspace:ro \
  -v /var/run/proxy.sock:/var/run/proxy.sock:ro \
  agent-image
```

**Privileges.** `--cap-drop ALL` strips Linux capabilities such as `NET_ADMIN` and `SYS_ADMIN`, which could enable privilege escalation. `--security-opt no-new-privileges` closes the route to extra privileges through setuid binaries. The seccomp option narrows the available syscalls: Docker's default blocks about 44, and a custom profile can block more. `--user 1000:1000` makes the container run as a non-root user.

**Storage.** With `--read-only`, the container's root filesystem is immutable, which prevents the agent from persisting changes. `--tmpfs /tmp:...` supplies a writable temporary directory that is cleared when the container stops. The `:ro` suffix on the `/workspace` mount lets the agent analyze the code without modifying it. Avoid mounting sensitive host directories like `~/.ssh`, `~/.aws` or `~/.config`.

**Resources.** `--memory 2g` caps memory usage to prevent resource exhaustion. `--pids-limit 600` caps processes and threads to prevent fork bombs. `--init` supports that limit by reaping zombie processes, which can otherwise use up the process limit and cause the agent's shell commands to fail.

**Network.** `--network none` cuts the container off from external networks. The last `-v` line mounts a Unix socket that connects to a proxy running outside the container.